Before a Model Context Protocol (MCP) server sends a sampling request that includes tools for the client's LLM, the client has to have announced that it supports tool use. Without that announcement the server **MUST NOT** send the request, and a client wanting such requests **MUST** make the declaration. The capability that carries this signal is `sampling.tools`, part of the Sampling feature that protocol version `2026-07-28` deprecated.